**Q: We carried "verify twice" and "be maximally thorough" over from an old prompt during a Claude API migration. They're five words total, so harmless?**

Those two were the expensive patterns in measured evals, because they trigger actions. "Verify twice" added 48% to per-case cost through duplicate lookups and re-deliberation. "Be maximally thorough" added 39% through unneeded tool calls. Together they cost roughly twice as much as all other measured cost-adding patterns combined. Their word count is beside the point, since prompt cost scales with the extra actions triggered and not with length. The percentages come from representative benchmark evals, so test removing these phrases on your own eval and check that quality holds.